**Which headers go on the Claude API request for listing vault credentials?**

Three optional headers are defined for the beta List Credentials endpoint, `GET /v1/vaults/{vault_id}/credentials`. They are `anthropic-version` (a string), `anthropic-beta` (an array of beta names) and `anthropic-workspace-id` (a string). The documented examples, whether for the Claude API, Claude Platform on AWS or Google Cloud (Anthropic managed), all send the first two with these values:

```bash
-H 'anthropic-version: 2026-10-21' \
-H 'anthropic-beta: managed-agents-2026-04-01'
```

Of those three examples, only the Claude Platform on AWS one sends `anthropic-workspace-id`. Authentication is supplied alongside these headers; the example against `https://api.anthropic.com` uses `Authorization: Bearer $ANTHROPIC_API_KEY`.